Biomni, a biomedical agent powered by Claude, automates the joint analysis of two kinds of large-scale single-cell data, scRNA-seq and scATAC-seq, in order to generate novel hypotheses. Anthropic's customer case study gives an example of a finding: one team discovered novel transcription factors regulating skeletal lineages, and the discovery emerged from Biomni's analysis of massive single-cell datasets.